A plugin folder kept under `~/.claude/skills/` or `.claude/skills/` is called a skills-directory plugin in Claude Code. Such a plugin can stop loading even when an organization hasn't locked skills at all: locking agents alone, hooks alone, or MCP servers alone has the same effect on it. Any locked surface is enough to trigger this, and the managed setting that does the locking is `strictPluginOnlyCustomization`.